# How to layer a review focus on an output style and check the request (Claude Agent SDK, Python)

An output style is a saved set of instructions for Claude. This procedure adds one-session priorities to a style called Code Reviewer and then confirms what Claude Code sent.

**1. Activate the style.** Select Code Reviewer with `/config` or in settings, and leave its file as it is.

**2. Append the priorities.** Use the `claude_code` preset, the Claude Code CLI's own system prompt, with an `append` value:

```python
import asyncio

from claude_agent_sdk import query, ClaudeAgentOptions

messages = []


async def main():
    async for message in query(
        prompt="Review this authentication module",
        options=ClaudeAgentOptions(
            system_prompt={
                "type": "preset",
                "preset": "claude_code",
                "append": """
                For this review, prioritize:
                - OAuth 2.0 compliance
                - Token storage security
                - Session management
                """,
            }
        ),
    ):
        messages.append(message)


asyncio.run(main())
```

These priorities steer this review only, and the saved style is not modified.

**3. Choose a way to capture requests.** The `messages` list above won't contain the style's instructions. Claude Code sends them in the main conversation as a system reminder, meaning text it adds beside your prompts, and the SDK stream excludes reminders. Two logging routes are available, and the SDK's `env` option passes environment variables:

- For files on disk, give `OTEL_LOG_RAW_API_BODIES` the value `file:<dir>`. Claude Code saves every request body in the directory you name.
- For a gateway you control, set `ANTHROPIC_BASE_URL` to a proxy that records request bodies.

**4. Read a captured request.** Go to its `messages` array and find the reminder that carries the style's instructions. It is wrapped in `<system-reminder>` tags inside a user message or, on some models, sent separately with the `system` role.